**Q: We generate long reports, so output tokens dominate our spend. How do the Claude Fable versions compare, and do the Mythos ones differ?**

Claude Fable 5.2 has the lowest output rate in the family at $40 per million tokens (MTok), with base input at $8. Claude Fable 5.1 and Claude Fable 5 both charge $50 for output and $10 for base input. Ten million output tokens therefore cost $400 on Fable 5.2 and $500 on either earlier version.

The Claude Mythos models mirror those numbers by version: Mythos 5.2 is $8 / $40, while Mythos 5.1 and Mythos 5 are $10 / $50. The Mythos models are limited availability, though, which means that only organizations verified through one of Anthropic's verification programs can use them.